**We're on Claude Enterprise and our organization stores its data outside the US. Before I script plugin rollouts for Claude in Slack, will that matter?**

Yes. The beta Claude Tag API is limited to Claude Enterprise organizations, and some of them still can't use it to add plugins to a Claude Tag Bundle, the object that gives Claude tools in the Slack channels and workspaces it's attached to. They are called "organizations with restricted changes", and the group includes organizations that store data outside the US, so plan for that restriction.

Be careful with removals too. An update replaces the Bundle's whole plugin list and drops every plugin you leave out. An organization with restricted changes might be unable to add any removed plugin back through the API.